An engineering manager wants speed reviews that come back in the same shape every time, so she can rank the fixes. The example `performance-optimization.md` custom slash command (a saved Claude Code prompt) in Anthropic's November 25, 2025 CLAUDE.md guide tells Claude to report each issue in seven parts:

```markdown
1. **Issue**: Describe the performance problem
2. **Location**: Specify file/function/line numbers
3. **Impact**: Rate severity (Critical/High/Medium/Low) and explain expected performance degradation
4. **Current Complexity**: Include time/space complexity where applicable
5. **Recommendation**: Provide specific optimization strategy
6. **Code Example**: Show optimized version when possible
7. **Expected Improvement**: Quantify performance gains if measurable
```

The severity rating gives her something to sort by. The command also covers code that is already well optimized: Claude is told to confirm that status, list the performance best practices properly implemented, and note any minor improvements possible.